**Three session webhooks worth wiring to an alert channel**

*I'd rather be pushed a notification than keep refreshing a dashboard. What should my Claude Managed Agents endpoint listen for at the session level?*

Claude Managed Agents (beta) has three webhooks that indicate a session needs attention:

| Webhook | Meaning |
| --- | --- |
| `session.status_idled` | The session went idle, for any reason; waiting for approval is one example |
| `session.budget_reached` | The session reached a budget |
| `session.status_terminated` | The session terminated |

Have your endpoint verify the signature on each delivery. Because `session.status_idled` fires every time a session goes idle, it does not tell you the reason; list the session's events to find that. A delivery can also be missed, so list your sessions on a schedule too.